**Any exceptions to needing a verified homepage domain when I send a Sign in with Claude app change for review?**

There's a narrow one. Normally, sending a change for review requires the app's homepage to be on a proven domain, which you establish by adding a DNS TXT record from the Claude Console. The requirement is waived when all you do is remove the homepage or remove the logo. A new name or a replacement logo doesn't fit the exception.

Think carefully before dropping the homepage from a live app. Adding, removing, or changing the homepage's hostname limits sign-in to test users, and changing it back doesn't lift that limit. Sign in with Claude is in beta, and its behavior can change.